**I'm new to Claude Tag and our Slack discussions run long. What are some good first things to ask it about a conversation?**

Three starter prompts work from a Slack discussion, each for a different need.

To catch up on what happened:

```text
what got decided in this thread, and what's still open?
```

To create an artifact from the conversation:

```text
turn this thread into a one-page decision doc
```

To track a project:

```text
where are we on the migration? What's blocked and on whom?
```

Treat these Claude Tag prompts as templates. Replace "the migration" with the name of your own project, for instance, and keep the part that asks what is blocked and who it is blocked on.